**Q: I uploaded a third-party skill to our Claude Enterprise account and it won't run yet. What's it waiting on?**

Your organization may have skill scanning turned on. On the Claude Enterprise plan, this setting checks each third-party skill you upload or edit for malicious content before the skill can run. Most scans finish in about one to two minutes.

If the scan blocks the skill, waiting longer won't help. You can't use a blocked skill until you fix what was flagged and upload it again. Editing a third-party skill also triggers the check, so expect the same short wait after changes.